SSE is the transport that the mcp-builder skill's best practices reference, in Anthropic's anthropics/skills GitHub repository, tells MCP server builders to stay away from. Its quick reference puts it this way: "Avoid SSE (deprecated in favor of streamable HTTP)". The two transports it does recommend are streamable HTTP, for remote servers and multi-client scenarios, and stdio, for local integrations and command-line tools.